**Keeping the wrong people out of a Common Room audience**

Net-new outreach should leave out customers, and a filtered audience should also drop teammates, people missing the email (for sequences) or phone (for call lists) the destination requires, and anyone sequenced within the last 30 days if the workspace offers that filter. The seller can override these, and Claude names each one it applied. An exclusion the workspace cannot filter on must be flagged, not quietly dropped. This cleaning step applies to filter runs of the contact-actions skill in the Common Room plugin.